**`BetaRunnableTool` for memory in PHP, and the Go and Ruby approach**

`BetaRunnableTool` is the PHP SDK's generic tool wrapper, and for the Claude API memory tool it wraps a handler closure that you write. Go and Ruby have no memory helper, so Anthropic's examples in those languages run the tool-use loop themselves: they receive Claude's request, execute it and send the result back. All three examples keep data in an in-memory store meant for demonstration. Replace it with your own storage, and add the path validation it skips, which rejects paths outside `/memories`.